**With custom retention on Claude Enterprise, I believe the clock on a Cowork scheduled task run starts at its last activity, and the files go when the run goes. Correct?**

Correct on both points, for runs that custom data retention covers. Anthropic's changelog entry of December 8, 2026 says the retention period is counted from each run's last activity. After that period ends, a covered Claude Cowork scheduled task run is permanently deleted along with its transcripts and workspace files. Because the deletion is permanent, anything you want to keep from a covered run needs saving before its period ends. On Enterprise plans this applies to most scheduled task runs, and Anthropic's Help Center has details on what is deleted.